# Worked Example: Two Tagging Errors in the Claude API

Suppose an organization has a project tag key named `team` that accepts any value. A project tag key is one of the organization's named tags, and a project holds a value for it. A developer using the Claude API's beta organization endpoints tries to give a project the value `search` for this key and hits two errors in turn.

**First attempt.** The developer writes the key in `tags` as `Team`. The response has HTTP status 400 and the code `unknown_tag_key`. That code means a key in `tags` does not exactly match the name of one of the organization's tag keys. Matching is case-sensitive, so `Team` and `team` count as different names.

To see which keys exist, the developer calls List Project Tag Keys, which returns the organization's keys with the newest at the start:

```
GET /v1/organizations/apps/project_tag_keys
```

**Second attempt.** With the key corrected to `team`, the request fails with another 400, this time `too_many_unlisted_tag_values`. The key accepts any value, but it has reached its limit of different values that are not on its list, and `search` would be a new one.

Three ways forward are available:

1. Choose a value that `team` has had before.
2. Record the value under another tag key.
3. Have an owner switch `team` to a list in claude.ai's settings, and add `search` to that list.

The developer needs this exact value under this exact key, which rules out the first two options, so the request goes to an owner.